Five groups of success criteria define when an autonomous coding agent has finished the JIRA-like project management app from Anthropic's AWS re:Invent 2025 demo: functionality, user experience, technical quality, visual design and build. The app is called Canopy, and the criteria are written in its build plan, `prompts/canopy/BUILD_PLAN.md`. That file lives in anthropics/riv2025-long-horizon-coding-agent-demo on GitHub, an archived repository that receives no further updates, bug fixes or security patches.